A cybersecurity firm turned on Anthropic's safeguards program some time ago, purely for its own analysts. It is now launching a threat-report product and assumes that the same organization can start offering the program to clients right away.

One more check is needed on Claude Platform. If an organization has Enterprise Frontier Safeguards (EFS) only for its own use, or once had it that way, its Anthropic account team must confirm that the company can offer EFS to its customers. This belongs to the access check, before the firm continues to connecting a bucket or creating a workspace.

A company without an account team contacts the Anthropic sales team at https://claude.com/contact-sales. The firm also needs to keep client traffic and its analysts' internal use of Claude in separate organizations.